Before a Claude agent can search a knowledge base, the Python code needs an authenticated connection to the database that stores the embedding vectors. The March 14, 2024 Claude Cookbook notebook on building retrieval-augmented generation (RAG) agents with LangChain v1 keeps those vectors in Pinecone, which requires a free API key. With pinecone-client pinned at 3.1.0, the connection comes from importing the `Pinecone` class and passing the key as `api_key`:

```python
from pinecone import Pinecone
pc = Pinecone(api_key=PINECONE_API_KEY)
```

Here `PINECONE_API_KEY` is a string variable that holds your own key.